**Are the June betas dead? I figured anything dated 2026-06-01 stopped counting for Claude's fallback credit once the 2026-07-01 names appeared.**

Both June-dated headers remain listed options for fallback credit, the beta that discounts a retry on another model after a refusal. They differ in reach.

`fallback-credit-2026-06-01` is listed on every supported platform, including Amazon Bedrock, Amazon Bedrock (bedrock-runtime) and Claude Models on Google Cloud (Google managed).

`server-side-fallback-2026-06-01` is narrower. It appears for just four platforms: the Claude API, Claude Platform on AWS, Claude Models on Google Cloud (Anthropic managed) and Microsoft Foundry.

For new Messages API code, the standard instruction is to send `fallback-credit-2026-07-01` on the first request and on the retry.